**`--capacity` on the Claude Code self-hosted runner**

`--capacity` is the flag that caps how many sessions a Claude Code self-hosted runner runs at once. The runner is the process that executes cloud sessions inside your network, and self-hosted environments are in public beta on Team and Enterprise plans. The flag counts sessions and does not divide CPU or memory among them. With `--capacity 4`, for example, up to four sessions run in the container and all of them draw on the container's same CPU and memory.